**Q: So I'm sketching a Claude Code plugin where the backend needs to push updates to the client as they happen, kind of like a shared document. Is there an MCP server type meant for that sort of thing?**

WebSocket is the one to look at. The plugin-dev toolkit's reference on MCP (Model Context Protocol) server types lists five use cases for WebSocket servers: real-time data streaming, live updates and notifications, collaborative editing, low-latency tool calls, and push notifications from the server. Your shared-document idea touches collaborative editing, live updates and server push. A Claude Code plugin declares such a server with `"type": "ws"` and a `wss://` URL.